# How to find which plugins your Claude organization uses

On Claude Team and Enterprise plans, **Organization settings** gives one usage view across all of an organization's plugins and skills. Owners and Primary Owners can open it, and on Enterprise so can members whose custom role includes viewing or managing the organization's libraries. The role labeled **Admin** in the members list doesn't include these settings.

1. **Open the list.** In **Organization settings**, go to the **Inventory** tab of **Plugins & skills**. If your layout has a **Library** group instead, open its **Plugins** page, which lists the same items. The link is https://claude.ai/admin-settings/skills?tab=inventory.
2. **Sort by use.** Set **Sort** to **Most users**, which puts the most-used items first.
3. **Read the Users (30d) column.** Each number is the count of distinct people in your organization who used that plugin or skill in the last 30 days.
4. **Treat a dash as missing data.** A dash means there's no data for the item. It doesn't mean that nobody used it.
5. **Open an item for more detail.** From the **Inventory** tab, an item's page shows **Users (30d)** again and adds **Activity (30d)**, the number of times the item was used in the last 30 days.

The two figures on the item's page answer different questions. **Users (30d)** tells you how many people reached for the item, and **Activity (30d)** tells you how often it was used. A plugin showing 4 users and an activity figure of 300 was used many times by a small group, while one showing 60 users and an activity figure of 75 was used by many people about once each.